**Q: Isn't it redundant that the MCP Inspector checks my Server Card's CORS from both its backend and my browser? Which result should I believe?**

Each probe does something that the other can't. The Inspector's Node backend can read every response header, so its probes say exactly what is missing. Only a browser enforces CORS, though, which makes the browser probe, **CORS (this browser)**, the ground truth.

In practice, take the browser result as the answer to whether the card is readable, and use the backend groups, **CORS preflight** and **CORS on GET**, to find the header to fix. All three appear in **Server Card Hosting Checks**, the web client report (Inspector 2.21.0 and later) on how a Server Card, the JSON description of a remote MCP server, is served.